**Redirect URI and Redirect port by provider (Claude Desktop bootstrap, PKCE)**

The redirect URI and the **Redirect port** field depend on the identity provider when Claude Desktop signs users in with PKCE to reach a bootstrap server, the HTTPS endpoint that returns each user's configuration.

- **Microsoft Entra ID:** register `http://127.0.0.1/callback` under **Mobile and desktop applications** and leave the port empty, since any local port is allowed.
- **Okta:** register a URI with any fixed port, such as `http://127.0.0.1:53180/callback`, on a **Native** application, and set the field to that port.
- **Other OIDC providers:** register `http://127.0.0.1/callback` and set a port only if exact-port match is enforced.